Suppose a Claude Managed Agents (beta) session was created with a $5 cap, written "500" because amounts are in cents, and has consumed $3 of list cost. The cap can rise to "800" or drop to "400", since both exceed what was consumed. A value of "300" or "200" is not allowed, because neither is above $3. Both raising and lowering are done by updating `budget` through UpdateSession, `POST /v1/sessions/{session_id}`.